Zapier for Sales, according to its Claude marketplace listing, handles four headline sales tasks. It can text new leads within minutes. It can log call notes from Plaud, Fathom and Fireflies to the CRM, the customer relationship management system where leads and deals are kept. When a Calendly meeting is booked, it can create a deal. It can also track proposals in PandaDoc and Docusign.